**Shipping a leaner prompt while chats are still open**

A support bot on the Claude API has hundreds of chats in progress when its team finishes a slimmer set of instructions and tool definitions. The new version should apply to chats that start afterward, while open chats keep the old one. Altering what a live chat has already sent can restart its prompt cache and slow the next first token. The rule follows from where such reductions land: they rewrite `system` or `tools`, so the gap between conversations is their place.